**Checking or changing the active style in a Claude Code session**

To see which response styles Claude Code offers and which one is active right now, a single slash command typed with nothing after it produces the list and flags the current entry. Adding a style name after that same command changes the style, so someone who finds the default responses too long can move to the built-in Concise style in one step. The command is `/output-style`:

```text
/output-style
/output-style concise
```

The first line lists the output styles, and the second line switches to Concise.